Work that touches local files, uses the person's computer, or has Claude driving Chrome from a different surface depends on the Claude Desktop app being open and connected. A session running in the cloud does not lift that requirement. Reading the current browser tab is the simpler case: it takes no additional setup in the side panel of Claude in Chrome, the browser extension for paid Claude plans.